`review-notices/<id>.json` is the Amazon S3 location of a Safety Notice file in an Enterprise Frontier Safeguards (beta) Case bucket. A Safety Notice is Anthropic's message about your Safety Cases or your organization, and its `id`, which starts with `rvn_`, names the file:

```
review-notices/rvn_01Jt5Yw2MnQx8VbK4zRcHd6F.json
```

Once written, the file is never changed by Anthropic. The prefix holds only the notices that Anthropic chooses to write as files, while the Safety Cases API lists all of them.